An irrigation planner for a farm cooperative has helper agents inspect watering schedule files. One announces that "zone 4 overlaps zone 7", and the agronomist spends an hour trying to see where that came from.

Anthropic's orchestration mode example for the Claude API (Python SDK, `claude-opus-5-6`) asks for proof alongside every result. Subagents, the small parallel agent loops that each handle one subtask, return their work through a custom tool named `report_findings`. Each item in its `findings` array has three required fields, so the schema has no place for a bare assertion:

```python
"properties": {
    "claim": {
        "type": "string",
        "description": "The finding, one sentence",
    },
    "evidence": {
        "type": "string",
        "description": "How it was verified (file, line, or command output)",
    },
    "severity": {
        "type": "string",
        "enum": ["high", "medium", "low", "info"],
    },
},
"required": ["claim", "evidence", "severity"],
```

With this shape, the overlap claim is meant to arrive with the file, line or command output that verified it.